**Choosing how much Claude Opus 5.6 thinks when you used to set 10,000 tokens**

A 10,000-token thinking budget, as used on a model such as Claude Opus 4.6, should not be translated into a setting for Claude Opus 5.6. The recommended route is to start at `medium` and compare several levels on your real workload. Those levels (`low`, `medium`, `high`, `xhigh`, `max`) are values of `effort` inside `output_config`, used with the adaptive thinking type. In Python SDK arguments to `client.messages.create`, the edit looks like this:

```python
# Before (claude-opus-4-6)
thinking={"type": "enabled", "budget_tokens": 10000},

# After (claude-opus-5-6)
thinking={"type": "adaptive"},
output_config={"effort": "medium"},
```